Blue font usually marks an input, black font a formula, and green font a link to another sheet in a financial model template. Cell shading can serve the same purpose of showing which cells take typed data and which ones calculate. These are described as common conventions in the 3-statement-model skill from Anthropic's anthropics/financial-services repository, which directs Claude to read such cues while reviewing a template's structure ahead of data entry.